`IZoomVideoSDKRawDataPipeDelegate` is the interface to implement for raw video capture in the Zoom Video SDK for Linux. Its `onRawDataFrameReceived(YUVRawDataI420* data)` override is where frames are saved to a file or processed. The delegate is attached inside `onUserJoin` or `onUserVideoStatusChanged` by subscribing it to the user's video pipe at a resolution such as `ZoomVideoSDKResolution_720P`.

```cpp
class VideoCapture : public IZoomVideoSDKRawDataPipeDelegate {
    void onRawDataFrameReceived(YUVRawDataI420* data) override {
        // Save to file or process
    }
};

IZoomVideoSDKUser* user = /* from callback */;
IZoomVideoSDKRawDataPipe* pipe = user->GetVideoPipe();
pipe->subscribe(ZoomVideoSDKResolution_720P, new VideoCapture());
```